Two goals conflict with each other when set on a single tool in a Claude API request. A tool that loads on demand through tool search can't also mark a prompt-cache breakpoint, which means `cache_control` has no place on a definition with `defer_loading: true`. Likewise, a user-defined tool whose inputs must follow its definition through strict tool use can't be opened to code running in the code execution sandbox: with `strict: true` set, `allowed_callers` must not list a code execution caller. Those are the only two exceptions to combining the tool definition properties that a given tool supports.